`anthropic>=0.91` is the requirement that the anthropics/commerce-agents packages declare, and that release brings the newest client class the repository's deployment guide uses. The class serves AWS Bedrock's Mantle endpoint, where credentials come from the standard AWS chain and ids are prefixed with `anthropic.`, as in `memory_model="anthropic.claude-haiku-4-5"`. A `ShoppingAgent` reaches Mantle when its `client` argument is an `AsyncAnthropicBedrockMantle`:

```python
from anthropic import AsyncAnthropicBedrockMantle

client = AsyncAnthropicBedrockMantle(aws_region="us-east-1")
```